**`block.type == "compaction"` as the detection test**

The test `block.type == "compaction"` identifies the block that the Claude API returns when threshold compaction (beta header `compact-2026-01-12`) reaches its trigger and attempts to summarize older context. Searching `response.content` for this block is the right way to detect a compaction. Checking `stop_reason` alone misses a case: its value is `"refusal"` rather than `"compaction"` when the summary was blocked. In Python, with `response` from `client.beta.messages.create`:

```python
compaction_block = next(
    (block for block in response.content if block.type == "compaction"), None
)
```